Claude Console access comes with Claude Platform on AWS, Anthropic's Claude service billed through AWS Marketplace. Customers use the Console, found at platform.claude.com, to view their usage, their cost, and their workspaces. The sign-in goes through the AWS Console. For teams migrating from Amazon Bedrock, the Claude Console is one of the gains of the move, since it offers quota visibility and usage analytics.